**`computer_20251124` on Claude Opus 5.5**

`computer_20251124` is a version of the computer use tool, and Claude Opus 5.5 on the Claude API doesn't accept it. The request fails with a 400 `invalid_request_error` whose message starts with:

```text
'claude-opus-5-5' does not support tool types: computer_20251124.
```

This is one case of a general rule: any computer use tool version that the model doesn't accept returns a 400. Including the beta header for that version does not change the outcome.